**Claude found a really useful view of our data in Bronto. Am I right that it can save that for my teammates, so we don't rebuild it every time?**

Yes, that is what saved searches are for. Through the Bronto connector, Claude can create a saved search, find existing ones and re-run them later. Saved searches can carry tags and custom visualizations. The view types Claude can save for your team are timeseries, top-lists, tables and geomaps. Among the connector's tools are `create_saved_search`, `get_saved_searches` and `run_saved_search`. In practice you ask Claude to save the view once with a tag and a visualization, and in a later conversation ask it to find that search and run it again.